# Decision Guide: Which Connectors Does an ip-legal User Need?

The ip-legal plugin in Anthropic's claude-for-legal repository supports intellectual property work such as trademark clearance, freedom-to-operate triage and renewal tracking. It can draw on outside systems through connectors, but none of them is required.

**If you have only file access,** you can use the core features as they are.

**If your practice already uses one of the supported systems,** these are the categories the plugin can work with:

| Category | Systems |
|---|---|
| IP management | Anaqua, CPA Global, PatSnap, Clarivate |
| Patent research | Solve Intelligence |
| Legal research | CourtListener, Descrybe |
| Document storage | Google Drive, SharePoint, Box |
| Messaging | Slack |

**If you are deciding whether to connect Anaqua,** the choice turns on how the portfolio is maintained. Without the connection, the portfolio is kept in `portfolio.yaml`, a file you edit by hand. With it, the renewal-watcher can pull the register automatically. The plugin works either way.

**If you choose to connect,** the plugin's onboarding skill, cold-start-interview, directs Claude to tell you how for any connector that shows as not connected. Its Anaqua example gives two routes. Claude Cowork users go to Settings → Connectors → Add → Anaqua and sign in. Claude Code users add the Anaqua MCP to their config, or add it via `/mcp`.